A developer of a legal-research assistant on the Claude API wrote a log filter that watches one response header for signs that Claude's earlier reasoning was discarded. The filter is quiet most days, and she takes that as good news.

The filter is reading the weaker signal. With preserved thinking, `thinking` blocks from earlier turns are sent back and checked, and a block can be dropped. The diagnosis header that may accompany a drop is best-effort and unpublished. The contract is the `input_transformations` field in the response body, which appears when the request carries the `thinking-binding-controls-2026-08-01` beta.

A block can be dropped on a response that has no diagnosis header, and it is dropped all the same. A pipeline built on the header alone misses each of those cases. She should count drops from `input_transformations` in the body.